**Q: Am I right that a Zoom Contact Center integration can start more than just chat and video channels?**

Yes. The Contact Center Integration guide in the partner-built Zoom plugin for Claude names four channel services: chat, video, ZVA, and scheduled callback. They appear in the second step of the guide's core architecture, which reads "Start channel service (chat/video/ZVA/scheduled callback)." That step follows the initialization of context and identity, and it precedes the handling of engagement events and context switches. Channel services come up again in the fifth and last step, where the integration ends them and cleans them up.